A firmware engineer named Lena wants her sensor changes reviewed against `release`, a branch she already has in her copy of the repository. She names it in the command, yet Claude Code declines to start and tells her to check that the branch exists.

Lena ran `/code-review ultra release`, which starts an ultrareview: a cloud review of the diff between her branch and the base branch she passed. That diff needs a merge-base, a commit shared by both branches. When Claude Code refuses with `Could not find merge-base`, the hint after the first sentence depends on what it observed. For a base branch that was already in the clone, the hint reads:

```text
Make sure <branch> exists locally or on origin (try `git fetch origin <branch>`)
```

Following it, Lena runs `git fetch origin release`. If another branch turns out to be her real base, she passes that one instead.